**Persistence of a subagent's thread**

Thread persistence is a property of subagents in Claude Managed Agents (beta). A subagent, an agent that received a delegated task, keeps its session thread after reporting, and the thread stays available until you archive it. The delegating agent can send that same subagent a follow-up, and the subagent retains everything from its previous turns. Workflow runs differ: the agent can't send follow-up messages to a run's threads, and the server archives each by the end of the run.